**The `user.message` event on Amazon Bedrock**

`user.message` is the `type` value of a user message event in a Claude Managed Agents session conversation. In Anthropic's sample 200 response from the beta Stream Events endpoint on Amazon Bedrock, this event carries four other fields: `id`, `content`, `sent_by` and `processed_at`. The sample ID starts with `sevt_`, and `processed_at` holds a timestamp.

```json
{
  "id": "sevt_011CZkZGPp1iBcp4kaQSihUm",
  "content": [
    {
      "text": "Summarize claim 2291.",
      "type": "text"
    }
  ],
  "sent_by": {
    "arn": "arn:aws:iam::111122223333:role/ExampleRole",
    "role_id": "AROAEXAMPLEID",
    "type": "role_actor"
  },
  "type": "user.message",
  "processed_at": "2026-03-15T10:00:00Z"
}
```